On a Claude Enterprise plan, an owner has to go to Organization settings and switch the feature on before the page for browsing coworkers' shared artifacts becomes active, since it starts out off. Team plans need no such step, because the feature is enabled by default there. The feature in question is Explore, which Anthropic announced on December 9, 2026 as a beta limited to eligible Team and Enterprise plans.